**Q: What does "seat" mean in Claude for government? Is it just a generic license we can share around?**

A seat is the entitlement that lets one person use Claude, so think of it as one seat for one user. Seats also aren't generic: each one belongs to a seat tier. That matters when a tenant administrator allocates seats on the **Seats** page of the tenant admin portal, because the limits are checked tier by tier. For example, the organizations on a billing account can't together hold more seats of a tier than the account's pool contains for that tier.